Sometimes a live run of a commerce agent reaches the right answer by a path the eval case did not expect. The fix is to widen the case so `calls_one_of` covers the acceptable set, not to pin it to the newly seen path. Pinning a route through `skill_loaded`, a single named component, or `never_calls` on a presentation tool is reserved for cases where the route is the behavior, such as the read behind a figure or term, or a write that must never occur. The commerce-evals skill in anthropics/commerce-agents sets this policy.